**Can you list the ways Claude's earlier thinking goes missing while requests still succeed?**

On the Claude API there are five: setting `prefix_mismatch_behavior` to `"drop_block"`, a batch item, switching models (say from `claude-opus-5-6` to `claude-sonnet-5-6`), moving the conversation to another account, and code that never sends thinking back. None of them raises an error. Sending the `thinking-binding-controls-2026-08-01` beta header makes the first four visible, because each then leaves an entry in the response's `input_transformations` array. The last one leaves no trace there even with the header, since the thinking was never in the request. To catch it, inspect your outgoing request bodies and confirm the history actually contains `thinking` blocks.